**Worked example: where the robustness evidence comes from in a binder-gauntlet run**

Suppose Claude is validating designed protein binders over several design rounds, using the binder-gauntlet skill from the anthropics/life-sciences repository and its order of work for when time is short. Topic 4 of the skill's dossier, robustness, covers pose persistence, self-association, refolding of the binder alone, and binding-dead mutants for the leads. That evidence arrives at different points.

In each round, Claude runs A8, the self-association check that co-folds two copies of a binder, on the shortlist. It runs with B1–B4 (chemical liabilities, charge, hydrophobic surface, aggregation-prone stretches), B7 (designability) and B8 (format and manufacturability), a batch that takes minutes. The current top N designs also receive A2, the monomer refold, together with A1 (re-prediction and pose agreement) and A5 (function/epitope test). Claude drops or redesigns candidates according to those results.

Ahead of the final pick, Claude finishes A1 and A2 for every design still kept, this time including the predictor held back from selection, and applies the A4 consensus rule. The refold-alone entry can now cover the whole kept set. Only then do the leads go through A9 (native-context checks), A6 (specificity panel) and A7. A7 supplies the binding-dead control mutants, which are 2–3-residue hotspot knockouts or charge reversals at the designed interface.

Pose persistence, check A10, belongs to the remaining items scheduled after those lead checks, so it is the last of the four robustness entries to be filled in.